**Finding before-and-after values for an organization setting change**

To learn which organization setting was changed and what it held on either side of the change, call the Compliance API endpoint `GET /v1/compliance/activities`. The old value typically appears in `previous_value` and the new one in `current_value`, though either may be missing or null, so parsing code should allow for that. A `type` string beside them identifies the setting, for example `allowed_invite_domains`. These entries are collected in the `updates` array of the `ClaudeOrganizationSettingsUpdated` activity.